A data analyst at a housing charity wants a simple way to see whether an AI model rates the seriousness of complaints as her colleagues do, and she looks for a precedent with a number attached. Prosper Global, a global humanitarian organization, ran such a controlled test for CARM, its Community Accountability Reporting Mechanism. A CARM colleague ran 20 real feedback cases through Claude, had them graded against the team's standard guidance, and then compared the results to the original human grades. Claude's proposed severity grades agreed with those of the trained human graders about 75% of the time. The figure describes that one test of 20 cases under CARM's own guidance, carried out while Prosper Global was piloting Claude rather than using it on live work.